**How to classify an offering built on Claude as promptable or non-promptable**

If you offer Enterprise Frontier Safeguards (EFS) or, on certain models, zero data retention (ZDR) to your own customers (end customers), you need to know the class of each offering. Follow these steps.

1. **List the offerings in your product.** Each one gets its own classification. In a product that has a fixed recap and an open chat, the chat is promptable even though the recap isn't.

2. **Ask whether end customers can tell Claude what to do in their own words.** Answer yes if they can type their own requests. Adding a system prompt doesn't change that answer. Answer no if they click a button, pick an option, or supply content, and you are the only one who writes the instructions.

3. **Ask whether end customers can get back whatever they ask for.** Answer yes if they can make Claude produce almost anything, such as code, essays, or a video of any scene. Answer no if they receive only what your product allows, such as listings from your catalog or answers about their own bookings.

4. **Combine the answers.** Two yes answers make the offering promptable. A no to either question, or to both, makes it non-promptable.

5. **Check every no.** A no counts only when your product enforces it. A system prompt by itself is insufficient, so confirm that the product has guardrails that hold the limit on instructions or output.